A team that wants a regulatory digest ready to read on Monday morning can look in the Claude marketplace on claude.com, where one plugin is described as writing exactly that. Its other listed duties are monitoring regulatory feeds, comparing newly issued rules with the team's own library of policies, and keeping track of both comment deadlines and gaps that remain open. The plugin is called Regulatory Legal.